A comic publisher's release checklist tracks the 35 page scans that make up each issue. To confirm them, the developer's script walks through the studio's entire upload history and picks out the matches.

The list endpoint of the Claude Files API accepts the IDs directly. Send them as `ids[]` query parameters, with a ceiling of 100 file IDs in one request, and the check finishes without any paging. The response is always one page, so its cursor field `next_page` comes back as `null`.

The script has to drop its paging arguments for this call, because `ids[]` can't be combined with `page` or with `limit`. An ID that doesn't resolve to a file in the workspace is left out of `data` with no error, so the checklist should compare the returned IDs against the 35 it sent.